After an update, a front-end developer called Oskar finds that his coding assistant refuses to run the project's build. He had only told it not to read the generated output folder, with this deny rule:

```
Read(./**/build/**)
```

The cause was a change in Claude Code 2.1.259 that applied `Read()` deny rules to the arguments of Bash commands. Under a rule like Oskar's, it denied `npm run build` in every mode. It also made `cd … && grep` prompt for permission even in auto mode.

Claude Code 2.1.260 reverted that change, citing those two problems. Moving from 2.1.259 to 2.1.260 removes the behavior that blocked Oskar's build, since the 2.1.259 check of Bash arguments against `Read()` deny rules is undone in that release.